Printing every rate limit of a Claude organization from Python needs no manual pagination, because the loop requests additional pages as it goes. The code should test `entry.models` before joining it, since entries that aren't model groups have null there. The call behind this is `client.organization.rate_limits.list()`, the Python SDK method for the Rate Limits API in the Claude Admin API.

```python
client = anthropic.Anthropic()

for entry in client.organization.rate_limits.list():
    print(entry.group.type)
    if entry.models:
        print(", ".join(entry.models))
    for limit in entry.limits:
        print(limit.type, limit.value)
```